**What goes into the weekly metrics check in Anthropic's product-management plugin?**

The plugin's metrics-review skill describes the Weekly Metrics Check as a short meeting of 15-30 minutes for the product manager, with the engineering lead maybe joining. Its purpose is to catch issues quickly, monitor experiments and stay in touch with product health. The agenda has five items: the North Star metric (the one at the top of the skill's metrics hierarchy) with its current value and week-over-week change, notable movements in key L1 metrics (the product health indicators), active experiments with their results and statistical significance, unexpected spikes or drops, and anything that triggered a monitoring alert. If something looks off, the team investigates. If not, it makes a note and moves on.